# Briefing: Connector Coverage in the Marketing Plugin

**Subject.** The marketing plugin in Anthropic's GitHub repository anthropics/knowledge-work-plugins, which handles content creation, campaign planning, brand voice management, competitive analysis and performance reporting. It is designed primarily for Cowork, Anthropic's agentic desktop application, and also works in Claude Code.

**Scope of connectors.** The plugin sorts the external tools it can work with into eight categories. Its files name each category with a placeholder that begins with two tildes: `~~chat`, `~~design`, `~~marketing automation`, `~~product analytics`, `~~knowledge base`, `~~SEO`, `~~email marketing` and `~~marketing analytics`. Every category lists at least one included MCP server and at least one other option.

**Four categories in detail.**

*Chat.* Slack is the included MCP server behind `~~chat`. Microsoft Teams is the single alternative named.

*Marketing automation.* HubSpot is included for `~~marketing automation`. Three alternatives are named: Marketo, Pardot and Mailchimp.

*Product analytics.* The plugin includes Amplitude for `~~product analytics`, and it names Mixpanel and Google Analytics as products that can take that role instead.

*SEO.* Two servers are included for `~~SEO`, Ahrefs and Similarweb. Semrush and Moz are the other options.

**Reading the lists.** Across these four categories, five servers are included: Slack, HubSpot, Amplitude, Ahrefs and Similarweb. An organization running Microsoft Teams, Pardot, Mixpanel and Moz matches none of those five, but each of its four products appears in the plugin's list of other options for the corresponding category.